**Q: I assumed the report-builder skill lists every notable thing it finds in the chat summary. Isn't that how it works?**

No, there is a cap. The output template for report-builder, a skill in Anthropic's small-business plugin, tells Claude to include three findings at most. Findings are the bullets under the summary's "What stands out" heading, each naming a specific record or group and a number.

The template gives its reasoning in one line: "A summary with nine bullets is a table with extra steps." Fuller detail has a place in the XLSX workbook that follows the summary on every run, which has a tab for each metric group and a tab of raw data.